Cleaning up unused lines went one line too far for an operations engineer at a catering-logistics company. He deleted the mail account name from the settings of the self-hosted Claude Managed Agents server, while the password stayed behind in the environment. The log reported the leftover:

```text
the CMA_MAIL__PASSWORD environment variable is set and mail.username is not
```

The two values go together: `CMA_MAIL__PASSWORD` is the environment variable with the mail password, and `mail.username` is the setting with the account name. To keep signing in to the mail server, he sets `mail.username` again. To drop the login, he removes the variable instead. Either choice resolves the mismatch, and the server needs a restart afterward. Running `check-mail` would have shown him the same error.